**Archive Tunnel and certificates**

Archive Tunnel, called with `POST /v1/tunnels/{tunnel_id}/archive` in the Claude API, archives more than the MCP tunnel itself. Every non-archived certificate on the tunnel is archived in the same operation. The archival is irreversible. The endpoint is part of the Tunnels API, a research preview that requires the `anthropic-beta: mcp-tunnels-2026-06-22` header and may change without a deprecation period.